A server-managed `env` block can't clear a user's shell export of a `CLAUDE_CODE_USE_*` provider variable or a non-default `ANTHROPIC_BASE_URL` in Claude Code. The export prevents the settings fetch, and the block arrives through that fetch. An `env` block in endpoint-managed settings, which are deployed to the device through OS policies or a managed settings file, doesn't restore the fetch either. Claude Code checks eligibility before it applies managed `env` blocks, so the endpoint-managed value changes the session's provider selection while the fetch stays skipped.